**Verification failed against our new CA. Would revoking one of the two CAs give me a clean start?**

No, leave both alone. When the `openssl verify` check doesn't print `OK` while you replace your own CA on a Claude Enterprise MCP tunnel, revoke nothing. Correct any setup error, then repeat the step that issues the server certificate from the new CA, and run the check again. On Helm, that step has you record the old Secret's name from `certificates.caSecret`. On a repeat, the value already points at a new Secret, so keep the name you first wrote down and don't overwrite it. On Docker Compose, likewise, the old CA files are saved only before the first run.